A virtual card keeps the real card number from being shared when an agent buys something for a business through Link, the digital wallet from Stripe. Two steps come before the payment: the agent confirms the item with the user, and Link requests approval of the spend. This way of purchasing is offered in the US by Claude Duet, Anthropic's app where Claude works as a proactive agent. Checkout at online stores with Shopify's Shop Pay is a second option, likewise in the US.